**Architecture decision record: poller settings for one container per session**

*Status:* accepted.

*Context.* We serve a self-hosted Claude Managed Agents environment (beta, header `managed-agents-2026-04-01`) from a TypeScript service. It uses `new WorkPoller()`, which polls the work queue and hands over each claimed session. For every work item, the loop starts a container whose entrypoint is `ant beta:worker run`, then moves to the next item. The poller has four options: `drain`, `blockMs`, `reclaimOlderThanMs` and `autoStop`. (Python's `work.poller()` writes `drain`, `block_ms`, `reclaim_older_than_ms` and `auto_stop`. Go's `environments.NewWorkPoller()` writes `Drain`, `BlockMs`, `ReclaimOlderThanMs` and `AutoStop`.) This record covers the last two.

*Decision 1: set `autoStop` to `false`.* With the default, `true`, the poller posts a stop signal for an item as soon as the loop body is done with it. Our loop body is done once the container starts, while the session's work is still ahead. The stop has to come from the worker in the container when that work ends, and `ant beta:worker run` posts it. Python would use `False` and Go `param.NewOpt(false)`.

*Decision 2: set `reclaimOlderThanMs`.* The value is a window in milliseconds. Items that were claimed but never acknowledged within it are reclaimed by the poller.

*Alternatives considered.* The container could call `EnvironmentWorker`'s `handleItem()` (Python: `handle_item()`; Go: `HandleItem()`) in place of the CLI command. That method posts the stop too, so `autoStop` would stay `false`. Calling `handleItem()` directly in the loop, with no container, leads to the same setting.

*Consequence.* Any custom entrypoint that replaces these two workers must post the stop itself when the session's work ends.